validate-data, a skill in Anthropic's Data Analyst plugin, describes its job as "QA an analysis before sharing -- methodology, accuracy, and bias checks," where QA means quality assurance. Its description names four occasions for using it: reviewing an analysis ahead of a stakeholder presentation, spot-checking calculations and aggregation logic, verifying that the results of a SQL query look right, and assessing whether the data actually supports the conclusions drawn.